**Why a project exception can't undo a managed deny in Claude Code**

When managed settings deny `Read(./.env)`, adding `Read(!.env)` to project settings or to the `--disallowedTools` flag leaves the file blocked. A deny defined in some other settings file survives such an attempt too. Claude Code applies the carve-out only to rules that come from the same source as the exception itself. That same-source limit belongs to the `!` negation, the gitignore-style pattern that makes exceptions in Claude Code's deny and ask permission rules.